**Federation without a profile file follows the profile rules**

A Terraform run that gets its Claude API token from the federation environment variables is subject to the same resource rules as a federation profile. In the Anthropic Terraform provider, that means its rule needs `workspace:developer` for Claude Managed Agents resources and `org:admin` for organization resources. A token that you pass in directly is judged by where it originated, whether federation or a login. The two places for passing one are the `ANTHROPIC_AUTH_TOKEN` environment variable and `auth_token` in the provider block.